**How to move pagination code from Anthropic Java SDK 1.x to 2.0.0**

The Anthropic Java SDK (anthropic-sdk-java) shipped version 2.0.0 on 2025-05-22 with breaking changes. It improved some class names and moved auto pagination, the helper that walks through every item across result pages, into shared classes. The same release added the Claude 4 models, the Files API, the code execution tool and the MCP connector, and it allowed some params to be passed positionally.

1. **Repoint pager references.** Search for `AutoPager` referenced on a specific `*Page` or `*PageAsync` type. Replace each reference with the shared `AutoPager` or `AutoPagerAsync` type from the `core` package.
2. **Rewrite asynchronous loops.** On the object returned for `AutoPagerAsync`, call `.subscribe(...)` to receive a callback for each page item. Call `onCompleteFuture()` for a future that completes when all items have been processed. Call `.close()` to end auto-pagination early.
3. **Rename manual paging calls.** `getNextPage` became `nextPage()`, and `getNextPageParams` became `nextPageParams()`.
4. **Guard those calls.** Both new methods return non-optional types and throw if another page is impossible to get, so test `hasNextPage()` first:

```java
if (page.hasNextPage()) {
    var next = page.nextPage();
}
```

5. **Fix any remaining references** to classes whose names were improved in this release.

A project that starts from a version older than 1.1.0 also picks up the changes of 1.1.0 (2025-04-03). That release extracted ContentBlockDelta events into their own schemas, added an enum validation method, and exposed a request body setter and getter. It also made datetime deserialization more lenient and union deserialization more robust.